For Claude in Claude.ai to read email threads, Drive file updates, calendar events and Slack conversations when assembling a status report, connecting the tools is the first step, and a second check follows it. After Gmail, Google Drive, Google Calendar and Slack have been connected to Claude, the user should confirm that each of them is toggled on. Those toggles are in the chat bar settings.